The `type` field of an `RBACGroupMember` object in the Claude API gives the object type, and its value is always `"rbac_group_member"`.

```json
"type": "rbac_group_member"
```

An `RBACGroupMember` object is what the Add RBAC Group Member endpoint returns when it adds a User to an RBAC Group. That endpoint belongs to the RBAC Groups API, which only Claude Enterprise organizations can use.